Keeping financial models current, gathering data and getting work done overnight are jobs that an investment firm's front office can hand to Claude, according to Anthropic. For data, Claude uses connectors to pull in what it needs, and for overnight work it runs scheduled tasks. Anthropic sets out these abilities for analysts and deal teams in its guide "The AI investment firm."